Oskar restricted which websites may talk to his local MCP debugging backend and concluded that the token was now redundant. Then a teammate showed him that a plain curl command wasn't affected by his website list at all.

In the MCP Inspector (v2), `ALLOWED_ORIGINS` is an origin allow-list that stops other web pages from driving the backend. A request that carries no `Origin` header, such as one from curl, a script or any other non-browser client, skips the check entirely. For those clients the real guard is the API token, sent as `x-mcp-remote-auth: Bearer <token>` on every `/api/*` route. Oskar should keep the origin list to block foreign web pages and keep token authentication on to block everything that isn't a browser.